**Q: What formats does a Zoom Meeting SDK bot get its raw audio and video in, and through which interfaces?**

A: Each stream has its own format and its own delegate interface. According to the Meeting SDK Bot (Linux) guide in the Zoom plugin, a partner-built Claude plugin in anthropics/knowledge-work-plugins, audio arrives as PCM data via `IZoomSDKAudioRawDataDelegate`. Video arrives as YUV420 frames via `IZoomSDKVideoRawDataDelegate`. This is the fourth stage of the guide's bot flow, processing media streams. It follows the stage in which the bot starts raw recording and subscribes to raw audio and video. From there the bot can write the PCM and YUV data or forward it to an AI pipeline.